With many launches on the quarter's roadmap, a head of legal wonders whether each one should get a long written analysis on top of its regular review.

The `feature-risk-assessment` skill in the Product Counsel plugin (`product-legal`, in Anthropic's `claude-for-legal` repository) answers no. It sets itself apart from the plugin's launch review in two sentences: "The launch review is broad. This is deep." Most launches, it says, don't need the deeper document. It is for the 10% where "PIA done, shipped" isn't the right level of scrutiny, the PIA being the privacy document generated by `/privacy-legal:pia-generation`.

The skill's examples of that minority are a novel AI feature, a children's product, and something a regulator is actively looking at. She can reserve the standalone assessment for launches where a single issue needs more than a table row.